A system prompt that bars extra review rounds keeps Claude Sonnet 5.5 at `xhigh` or `max` effort focused on the task:

```text
When the work the user asked for is done and its checks pass, stop and report. Don't start extra rounds of review or hardening on your own, and don't launch reviewer subagents unless the user asked for a review. If you think a deeper review is worth doing, say so at the end.
```

Tested on coding tasks at `max` effort, it stopped reviewer subagents and lowered session cost by about a third with unchanged quality. Self-started reviews by the main agent became less frequent but did not vanish.